**One developer is blocked, and the one beside her is not**

On Monday, Ngozi starts Claude Code and sees a message that administrator policy requires a Cloud gateway sign-in. Her teammate Felix received the same IT update and keeps working without any prompt.

IT pushed a managed settings file containing `forceLoginMethod` and `forceLoginGatewayUrl`, the login keys for the Claude apps gateway, a self-hosted service that signs developers in through the corporate identity provider. Once that file is on a machine, a developer who hasn't completed the gateway sign-in sees this kind of message. To clear it, Ngozi runs `/login`, presses Enter on the **Cloud gateway** screen, and finishes the browser sign-in.

Felix selects Amazon Bedrock with the `CLAUDE_CODE_USE_BEDROCK` environment variable. Developers who select a cloud provider through an environment variable such as that one don't need the gateway sign-in.